**Our logger just records the `model` we put in the request. Good enough after we enable fallbacks?**

*We keep a per-response log of which Claude model produced each answer, and we stream everything.*

That log can be wrong once server-side fallback is on. This beta feature (header `server-side-fallback-2026-07-01`, on the Claude API and Claude Models on Google Cloud (Anthropic managed)) retries a refused request on another model inside the same call, and in a stream the switch can happen partway through the response. You might request `claude-opus-5-6` and have a different model write the remainder.

Any app that labels or logs the author should watch the stream for the handover. It appears as a content block of type `fallback`, whose `to.model` field names the model that takes over.